An engineer at a warehouse software company wants an assistant that runs scripts, calls his own stock-lookup function and reaches an external ticketing server over MCP. His draft piles all of it, including the server connection, into one list. Claude Managed Agents divides this between two optional arrays on the agent object, the stored configuration created at `/v1/agents`. The `tools` array holds three kinds of entry: the agent toolset, the MCP toolset and custom tools. The separate `mcp_servers` array holds MCP server connections. For his assistant, the connection to the ticketing server moves to `mcp_servers`, while the MCP toolset entry stays in `tools` alongside the agent toolset and the custom stock-lookup tool. Both arrays are top-level fields, and an agent that needs no MCP connection can omit `mcp_servers` entirely.